**Q: I came across a "Rebalance Rationale Memo" attributed to Anthropic. What is it, and is it meant to be a finished document?**

It is a template inside Claude for Financial Advisors, an Anthropic plugin of ready-to-run workflows for Claude Cowork. The plugin's portfolio-rebalance-review skill includes it at `skills/portfolio-rebalance-review/templates/rebalance-rationale-memo.md`. A memo produced from it is a draft. The "Prepared by" field in the header reads "[Claude draft — for advisor review]", so the document itself says that an advisor still has to review it. That matches the division of labor in the plugin's README: Claude gathers, organizes, summarizes, compares and presents information, while the advisor exercises judgment, makes the recommendation and gives the advice.